A film-subtitling assistant detours to a second Claude model, with a shorter system prompt, for quick timing questions, then comes back to Claude Fable 5.1 with the original prompt restored. The developer expected `prefix_diff.py`, the preserved-thinking migration script that compares request pairs, to complain about the prompt changing twice, but the round trip passed.

The script handles this case deliberately. It passes a round trip when two conditions hold. The detour model is one that doesn't run the prefix check, the API's test that the conversation before a thinking block is unchanged, and the script recognizes it by its Claude API ID. The return request also undoes the change made to `system` or `tools`.

Outside that case the script doesn't know which models read each other's blocks and can flag pairs that the API accepts, so confirm those with the preserved-thinking probe.